"It rotates on its own, right?" asks a manager at a wedding-photography booking service. The team issued the TLS certificate for claude.ai's link to the calendar server from its own certificate system, and nobody has been assigned to watch the date.

For a Claude Enterprise MCP tunnel deployed with "Your own server certificate", nothing in the deployment renews it. This option is the one selected by the following block in `values.yaml`:

```yaml
certificates:
  serverCertSecret: tunnel-tls
```

Such a deployment runs no setup component and no renewal job. The proxy uses the `tls.crt` and `tls.key` that the team placed in the `tunnel-tls` Secret, and the team must renew that server certificate before it expires. This is the option's trade-off: the certificate authority's key stays out of the deployment, and issuing and renewing the certificate are your work.